**`geo` in Create External Key**

`geo` is an optional body parameter of the beta Claude API endpoint Create External Key (`POST /v1/organizations/external_keys`). It sets the data residency geo of the external key config, and that geo selects the region the key is used in. The only supported value is `us`. The returned object reports the setting in its own `geo` string field, as in `"geo": "us"`.